A wedding florist keeps photos of her arrangements in her MegaScenes library and wants one of them on a poster in her shop window. The picture looks fine on her phone, but she worries it is too small to print large. Image Upscaler, a plugin listed in the Claude marketplace, is made for this kind of job. Its listing says it enlarges, enhances and sharpens an image from the person's MegaScenes library, to either 2x or 4x. Print is one of the three uses the listing names, along with wallpapers and 4K screens. The florist's photo is already in her MegaScenes library, which is where the plugin takes its image from, so she can add the plugin to Claude from its marketplace page and ask for that photo at 2x or 4x.